Tool output and the reminder to batch calls travel as two separate history entries when a Python agent for Claude Fable 5.1 has the beta header `mid-conversation-system-clear-at-2026-08-21` enabled. The user turn carries nothing except the `tool_result` blocks gathered in `tool_results`. The reminder, held in the string `BATCH_NUDGE`, asks the model to request all independent items in one response and comes immediately afterward. Its `clear_at` field makes that second entry a turn-scoped system message.

```python
messages.append({"role": "user", "content": tool_results})
messages.append(
    {"role": "system", "content": BATCH_NUDGE, "clear_at": "next_user_message"}
)
```